**Refunds for unused Claude Pro, Max, or Ultra time on a claimed account**

How leftover subscription time is refunded depends on where the plan was purchased. Customers billed directly by Anthropic get a prorated refund and need not cancel anything, since cancellation happens on its own once they pick an option or the deadline arrives. Google Play customers depend on a cancel-and-refund request that Anthropic sends to Google Play, so they should verify the result there and end the plan themselves if it still shows as active. These rules apply when a Claude Enterprise domain claim closes the personal account.